Step one in a locksmith dispatch app's build plan reads "open a conversation with Claude," and step two reads "define the assistant." The PHP developer needs to swap them.

Claude Managed Agents, reached through `$client->beta` in the Anthropic PHP SDK, separates the agent (a reusable, versioned configuration) from the session (a run that uses it). `$client->beta->sessions->create` needs an agent that already exists, so `$client->beta->agents->create()` is the required first step.

```php
$agent = $client->beta->agents->create(
    name: 'Dispatch Assistant',
    model: 'claude-opus-5-6',
    system: 'You summarize locksmith call-outs.',
);

$session = $client->beta->sessions->create(
    agent: $agent->id,
    environmentID: $environment->id,
);
```

Here `$environment` comes from an earlier `$client->beta->environments->create` call. Both calls appear together only to show the order. In production the agent is created once during setup, its ID is stored, and request handlers create only sessions.